A systems administrator at a retail chain has been handed a ticket: get Claude activity into the security platform the team already runs. He has budgeted time for a long project and doesn't know where to begin. The company is a Claude Enterprise customer.

An integration built on the Claude Compliance API takes two steps for Claude Enterprise.

1. He asks the organization's Primary Owner to enable the Compliance API, which only the Primary Owner can do, and an access key is then created. Owners can create keys limited to their own organization.
2. He connects the instance to a supported security platform. Setup guides are available in the list of available integrations.

Claude activity then flows into the same dashboards and workflows the team uses for every other application. Claude Platform customers follow a different route and contact their Anthropic sales team.